A product might use three earlier Claude models for three different features and plan to upgrade them to Claude Haiku 5.5, Claude Opus 5.6 and Claude Sonnet 5.6 respectively. No shared guide spans those three targets, so the team has a model-specific document to read for each feature: the Claude Haiku 5.5 migration guide, the Claude Opus 5.6 migration guide and the Claude Sonnet 5.6 migration guide.